"Do I have to list my analyst twelve times?" asks the developer of a chess coaching app, who wants twelve tournament games annotated side by side. One listing is enough. In a Claude Managed Agents multiagent session (beta), the roster names the agents that a coordinator may delegate to. Its 20-entry cap counts listed agents, not uses, and each rostered agent can be spawned many times. With the Python SDK, where `analyst` is an agent created earlier:

```python
coach = client.beta.agents.create(
    name="Head coach",
    model="claude-opus-5-6",
    system="Spawn one Game analyst per game file, in parallel, then merge their notes.",
    multiagent={"type": "multiagent_20261001",
                "subagents": {"type": "enabled",
                              "predefined_agents": [analyst.id],
                              "inline_agents": {"type": "disabled"}}},
)
```

Twelve games take one roster entry and twelve threads. The number that bounds spawning is the session's limit of 25 child threads, which includes idle ones, so finished threads need archiving if more are wanted.